After weeks of poor results from a trial that has language models change code automatically, a platform team lead is unsure whether the weak start means the idea is wrong. He asks whether others struggled at this stage.

Spotify did, according to Niklas Gustavsson, its Chief Architect and VP of Engineering. In his Office Hours interview with Boris Cherny, he said Spotify began using LLMs (large language models) to automate code changes early: "It was pre-Claude. It was like early GPT days." He called it a real struggle to begin with. Once the team worked out how to use "LLMs and judges" and tack the pieces together, the results became inspiring. Gustavsson limited the claim: those results did not fix all of Spotify's problems, but they gave insight into where things were heading.